Kenji, a backend developer, collects records of edits to one outbound traffic rule and wants them in order, with a way to notice a missing edit. He also wants to spot the edit after which the rule began applying to every URL path.

The Claude Compliance API's `ccr_agent_proxy_rule_updated` activity, from `GET /v1/compliance/activities`, gives him both. It describes an agent proxy rule, which decides what happens to a session's matching outbound requests. Its `version` is the rule's version after the update and increases by one on every update, so a jump from 6 to 8 shows a record he lacks.

```json
{ "rule_id": "apr_01HX...", "version": 8, "path_pattern_count": 0 }
```

The `path_pattern_count` field says how many request path patterns, either prefixes or regular expressions, narrow the rule after the update. A value of 0 means the rule matches every path.